**Claude Opus 5.5 in Claude Desktop**

Claude Opus 5.5 gained support in Claude Desktop with v2.2553.13, released on 2026-09-21. The addition was listed among the app's general changes. That version bundled Claude Code 2.1.280, added `AGENTS.md` support in the Code tab (not yet in third-party deployments), and reported no user-facing changes specific to Cowork or to third-party (3P) deployments.